**Claude Code compared with autocomplete**

Claude Code works at the level of tasks. Given an instruction such as "fix the failing tests," it reads files, runs commands and makes edits across multiple files until the job is done. Copilot or Cursor autocomplete does something narrower: it suggests the next few lines. A good first task for Claude Code is a bug that is tedious but not hard and has been put off, for example "the test in [file] is flaky, figure out why." Let the agent read the code rather than explaining the code to it.